A genealogy research assistant holds very long chats, and its Rust developer has just added a request setting meant to keep that growing history manageable. The code compiles, so the developer assumes the beta feature is fully switched on.

One step is missing. The setting is compaction, a beta feature configured through `context_management`. In the Claude API Rust SDK (itself in beta), setting a beta field doesn't add its header, so the request must call `add_beta()` too. The beta header for compaction is `compact-2026-01-12`:

```rust
use anthropic::types::beta::messages::{
    BetaCompact20260112Edit, BetaContextManagementConfig, BetaMessageParam, MessageCreateParams,
};

let mut params = MessageCreateParams::new("claude-opus-5-6", [BetaMessageParam::user("Hello")], 16000)
    .add_beta("compact-2026-01-12")
    .context_management(BetaContextManagementConfig::new().add_edit(BetaCompact20260112Edit::new()));
let message = client.beta().messages().create(&params).await?;
```

The two chained calls belong together: `.add_beta("compact-2026-01-12")` supplies the header and `.context_management(...)` supplies the configuration. The request goes through `client.beta().messages()`.